**The Messages API as the destination for Text Completions code**

The Messages API is what integrations built on Claude's legacy Text Completions API should use instead. With API version `2026-10-21`, Text Completions is removed from five tools: the `ant` CLI and the TypeScript, Go, Java and Ruby SDKs. There is a second reason to switch beyond tooling, which is that newer models and features don't support Text Completions.